An older Ruby application that schedules swimming lessons still runs on Ruby 3.1. Its maintainer wants Claude to write the reminder messages for parents and has begun sketching a hand-made wrapper around the Claude API, complete with her own type annotations.

The Anthropic Ruby SDK makes that wrapper unnecessary. It is distributed as a gem named `anthropic`, and Bundler adds it to the application's `Gemfile` with one command:

```bash
bundle add anthropic
```

She has one thing to do first. The gem requires Ruby 3.2.0 or higher, so the application must move up from 3.1. The annotations don't need to be written by hand either: the library ships with comprehensive types and docstrings in three formats, YARD, RBS and RBI, and it includes Sorbet types.